**Q: For the second call in a Claude tool exchange (Python SDK), can I drop the earlier messages and the tool definitions to keep things short?**

Keep them. The follow-up request retains the original user question, adds Claude's reply as an assistant message, and then adds the user message holding the `tool_result`. The same `tools` and `tool_choice` are passed again. Below, `messages` already holds the question, `response` is the first reply, `tool_use` is its `tool_use` block and `weather` is your function's output:

```python
messages += [
    {"role": "assistant", "content": response.content},
    {
        "role": "user",
        "content": [
            {"type": "tool_result", "tool_use_id": tool_use.id, "content": weather}
        ],
    },
]
followup = client.messages.create(
    model="claude-opus-5-6",
    max_tokens=1024,
    tools=tools,
    tool_choice={"type": "auto", "disable_parallel_tool_use": True},
    messages=messages,
)
print(next(block for block in followup.content if block.type == "text").text)
```

The last line prints Claude's final answer.